Issuing and tracking a gateway key for each of four hundred developers has become a weekly chore for Dana, who manages access at a retail company. Everyone already logs in to other tools with a work account, and she wonders whether Claude Code could use that too.

It can, through sign-in with company accounts. Starting with Claude Code v2.1.347, developers can sign in to an LLM gateway with their company account in place of a gateway key. Two conditions apply: developers reach the gateway through `ANTHROPIC_BASE_URL`, and the gateway accepts tokens from the company's identity provider.

Supported providers are Microsoft Entra ID, Okta, and other OpenID Connect providers that don't require a client secret. Dana turns the feature on with the `inferenceIdpOidc` setting, which she distributes through managed settings together with the gateway address.